`autoModeRules` (Auto mode rules) and the Beta key `sshHostSandboxUnavailable` (what happens when the sandbox cannot start on an SSH host) shipped in Claude Desktop v6.28899.2 on 2026-11-19 with a rollout warning. Administrators were told to update all devices before putting either key in a device profile. Older versions on Linux can refuse a profile that contains any key they do not know, and older versions on Windows refuse a profile made up only of such keys. When that happens, the settings made in Setup stop applying as well.